`container={"id": <id>, "skills": [...]}` is the form of the Claude API `container` parameter for reusing a code execution container when Skills are in use. The `id` key takes the last `container.id` received in a response, and the `skills` key takes the list of Skills. In Python, with `container_id` and `skills` already defined:

```python
response = client.messages.create(
    model="claude-opus-5-6", max_tokens=16000, messages=messages, tools=tools,
    container={"id": container_id, "skills": skills},
)
```